What does a C# wine-cellar companion need if it should recall a collector's tastes, look up current auction news, and find the right helper among its many tools? Its developer expects three different setups and at least one beta flag.

The Claude API's memory tool, web search tool and tool search tool share one pattern in the C# SDK. All three are non-beta, used through `client.Messages.*`, and each is wrapped in a `ToolUnion`. Memory is added like this:

```csharp
Tools = [new ToolUnion(new MemoryTool20250818())]
```

Web search is `new ToolUnion(new WebSearchTool20260318())` on Claude 4.6 and later models, Fable and Mythos included. Older models, Vertex, and Foundry deployments hosted on Azure use `WebSearchTool20250305()`. Tool search wraps `ToolSearchToolRegex20251119`, whose `Type` must be set explicitly to `ToolSearchToolRegex20251119Type.ToolSearchToolRegex20251119`.